**Q: Checking my reading of `MerchantAgent.stream_turn` in Anthropic's `commerce-agents` repo: it only appends to the `messages` list I hand it, so I can persist that list unchanged afterwards. Right?**

Right, for the main loop in `merchant_agent_runtime`. You pass the conversation so far, ending with the operator's message. The turn appends its context (store context, memory facts and the clock) as a system message, followed by its assistant messages and tool results. It does this in place and edits nothing earlier, so the host stores the list as is.

Models before 5.5 follow a different loop. That one compacts a long `messages` list, and the host stores the whole list again when `turn_complete` has a nonzero `results_cleared`.